**The advisor gave a plan and I'd like the agent to follow up with `send_to_agent`, as it does with any other helper. Would that work?**

It won't. In Claude Managed Agents (beta), `send_to_agent` sends follow-up messages to subagents, and the advisor is not a subagent. It is a model that the agent consults mid-turn for strategic guidance. For the same reason, the agent's `list_agents` tool doesn't show it.

Each consultation runs in a platform-spawned thread named `anthropic.advisor`, which terminates itself when the consultation completes. A later consultation receives the primary thread's conversation so far.

Access is limited to the session's primary thread. Subagents can't consult the advisor, so decisions that need its input belong in the primary thread. Advisor models aren't available on Amazon Bedrock.